**`budget_tokens`: removed or deprecated by model**

`budget_tokens` is the Claude API parameter that sets a token budget for extended thinking. It is removed on Fable 5/5.1/5.2, Mythos 5/5.1/5.2, Opus 4.7+, and Sonnet 5+, where a request that includes it gets a 400. Opus 4.6 and Sonnet 4.6 treat it as deprecated rather than removed. All of these models should use adaptive thinking, `thinking: { type: "adaptive" }`.